A developer at a travel booking startup is moving an itinerary assistant into the team's Terraform repository. She starts by pasting the JSON body she used to send to the Claude API, including `{"type": "auto"}` for the permission policy, and wonders whether it can stay as it is.

It can't, because the beta Anthropic Terraform provider (`anthropics/anthropic`) shapes these objects differently. A typed API object becomes a map whose key is the type, so `{"type": "auto"}` turns into `{ auto = {} }`. The `configs` entries of a Claude Managed Agents toolset follow a similar pattern, each keyed by the tool's name:

```hcl
tools = [{
  agent_toolset_20260401 = {
    default_config = { permission_policy = { auto = {} } }
    configs        = [{ web_fetch = { enabled = false } }]
  }
}]
```

She takes the remaining arguments from the resource's Terraform Registry page.